**Access and oversight in a sales agent fleet**

Shahboz Ibragimov, a business development representative on Anthropic's Japan team, described on October 16, 2026 how he runs a group of agents called the Nakama ("the crew") on Claude Managed Agents, Anthropic's managed agent infrastructure, then in beta. The agents reach his email and the company's Salesforce records. Because those hold customer conversations and company records, he wanted the access controlled, and so the credentials live in managed vaults.

A managed vault protects the credentials that an agent uses to log in to an outside service. Examples are OAuth access and refresh tokens, API keys and personal access tokens. In Ibragimov's arrangement, each agent's deployment draws only on the vaults that its job requires, the agent never sees the credentials themselves, and he can revoke access in one step.

A second control covers decisions. A written rulebook defines each agent's lane, and items such as pricing questions, sensitive accounts or ambiguous asks are routed to him. The three agents that draft email (Henji for replies, Sabaki for first-touch messages and Nokori for meeting follow-ups) put a short summary at the top of every draft. He reads it, confirms, revises and sends, with no need to trace the whole thread.

On maintenance work, Ibragimov concluded that he had been too cautious. At first he updated the shared knowledge base and edited each agent's instructions by hand, assuming those jobs needed him. Both worked fine once he let go of them: the agents came to record their own learnings, and a coordinator agent updated the others' instructions when he asked in plain English. He summed up the lesson as "Give Claude more room, sooner."